Stops and signals on a Claude task work best as a pair. A stop is a limit that code or the Claude API enforces without the model seeing it, and used alone it ends the task with no answer. A signal is a count the model sees but nothing enforces, and used alone it doesn't hold when a call stalls. Each covers the other's weakness, as a task timeout does alongside a visible elapsed time.